**I'm new to the Claude for Financial Advisors plugin. If the estate platform simply has no record for my client, how is the estate brief supposed to say so?**

That case is a `NOTHING FOUND` return, which in the estate-and-tax-brief skill means the system was reached, was searched, and holds nothing for the household. The read is never re-dispatched, and the affected part of the brief says:

"Nothing found in [system] for [household] — searched [what the read reports it searched]"

The skill rules out three other wordings because each tells the advisor something different. The placeholder sentence says the system couldn't be reached. A "— pending" marker says the data is still to come. A candidate question says the search found someone else. None of those describes an empty result.